**Leaving Claude after connecting your bank accounts**

Priya connected her checking and savings accounts to Claude while planning a house purchase. The house is bought, and she is cancelling Claude Max with no plans to return. She assumes that ending the subscription will disconnect her banks as well.

It won't. The feature she used is Personal Finance in Claude, and two things happen when a paid plan ends: Personal Finance can no longer be opened, and the banks stay linked until she unlinks them. Someone who doesn't plan to come back should therefore unlink their banks before the plan ends, while Personal Finance still opens. Cancelling a Pro, Max, or Ultra subscription takes effect at the end of the current billing period, so Priya has until that date. The simplest order is to unlink the banks first and then cancel.